Suppose a Claude Messages API request has twelve content blocks and only the twelfth is marked for caching. Afterward the request has added a single entry to the cache, not twelve: one hash for the prefix running through block 12. A later request cannot match at block 6 or block 9 on the strength of that call, since nothing was written there. The rule in Claude prompt caching is that cache writes occur only at a breakpoint, a block carrying `cache_control`.